Claude Managed Agents is a product from Anthropic, described as a suite of composable APIs for building and deploying cloud-hosted agents at scale. "Composable" means the APIs are meant to be combined, and "cloud-hosted" means the agents run in the cloud. Rakuten, a global technology company, is one customer that adopted Claude Managed Agents to build agents that work alongside its employees.